To question or alter one piece of a plot, click that part of the figure. To pass a colleague a link, bring up the figure, table, or protein structure and choose **Share**. On a computer, genome tracks, molecules, proteins, and figures all open for exploration in the redesigned viewers of Claude Science in Claude, which is in beta. Team and Enterprise organizations may need admin action for certain features, and availability differs between organizations.